**The `selection:extend*` actions in Claude Code**

Six actions in Claude Code's `Scroll` keybinding context, available with fullscreen rendering enabled, extend the active text selection. `selection:extendLeft` (Shift+Left) and `selection:extendRight` (Shift+Right) extend it by one column. `selection:extendUp` (Shift+Up) and `selection:extendDown` (Shift+Down) extend it by one row and scroll the viewport once the selection reaches the top or bottom edge. `selection:extendLineStart` (Shift+Home) extends to the start of the line, and `selection:extendLineEnd` (Shift+End) extends to its end.